`stop_reason: "refusal"` can still be the final result when server-side fallback is in use. This Claude API beta retries a refused request on another model, but it promises no answer. If every model in the chain declines, the response has that stop reason, one `fallback` content block for each handover between models, and a `usage.iterations` list with the `message` entries followed by `fallback_message`. A `fallback_message` entry therefore shows that a fallback model ran, not that it complied.